**Exit code 99 in the reviewer's log**

A line reading `REVIEW-RUN-EXIT: 99` in the log of the Claude Cookbook's scheduled reviewer (`scheduled_review.py`, Python Claude Agent SDK) marks a skipped run, not a failed one. Cron fired while the earlier review was still holding the lock file. Seeing it once is ordinary overlap, but seeing it repeatedly shows that reviews take longer than the schedule allows. The tool behind it is part of util-linux on Linux and must be added on macOS, for instance from Homebrew's formula. It is `flock`, called with two options:

```
flock -n -E 99 .review.lock .venv/bin/python scheduled_review.py /path/to/your/repo
```